**Reference docs in claude-tag-plugins**

Reference docs in anthropics/claude-tag-plugins are the files under a plugin's `references/` folder that catalog a vendor's API endpoints. CONTRIBUTING.md requires them to be original summaries and not verbatim copies of vendor documentation. The stated reason is that vendor docs, such as those of Atlassian, Salesforce and Snowflake, carry restrictive terms, and "even substantial paraphrase can be an issue." Contributors are told to summarise the shape of the API in their own words.